Midway through a week of refactoring, a backend developer starts to doubt that his cross-session memory setup for Claude is doing anything. He wants a direct check, because the trouble could be his sign-in, the connection, or a setting.

The Kemory Plugin has a command whose purpose is to check whether Kemory is actually working:

```
/status
```

According to the plugin's Claude marketplace page, `/status` looks at credentials, API reachability, and the capture and context-injection settings. These line up with his suspicions. Credentials concern his sign-in, API reachability concerns whether the API can be reached, and the remaining items are settings. The capture setting is worth reading, since session capture in the Kemory Plugin is opt-in. Running `/status` covers all of these in one check.